Puppy owners chat daily with a dog-training coach on Claude Sonnet 5.5. Advice from a month ago rarely matters, so the app's code summarizes only the last fifteen turns and throws away everything earlier. The developer worries that a partial summary is riskier than a full one.

It isn't. Claude Sonnet 5.5 has preserved thinking, where the Claude API verifies replayed `thinking` blocks against their original conversation, and the recommended client-side shape is simple compaction: a summary sent as a plain user message with the new user turn. "Summarize the last N turns and drop the rest" qualifies too.

There is one condition: nothing older than the summary is replayed verbatim. If the app also resent the owner's first exchange word for word, the scheme would stop being simple compaction. Details worth keeping from that exchange belong in the summary text.